**My pull request shortens the `system` prompt in our Claude API requests to save tokens. Anything to read before merging, apart from running our evals?**

Read Anthropic's Preserved thinking page. It applies to any cost-saving change that edits conversation history, the `system` prompt or `tools`, and to switching models. The page tells you two things: which models run the preserved thinking check, and what a failed check does on each of them. Because the answer depends on the model, look up the one your requests use, plus the target model if a switch is planned. The same page governs which history edits are valid, and the client-side pruning recipes in Anthropic's cost guide and cookbook do not account for it.